The owner of a small gear shop wants help finding out why a batch failed. His lathes record no sensor data, nothing is connected live, and all he has is a folder of scheduled files.

That is enough for the `root-cause-capa` skill in Anthropic's Claude for Manufacturing plugin, which runs on exports alone. Scheduled files of sensor and inspection data are its designed path.

A missing historian export, meaning the file of sensor history, is described by the skill as very common because most assets are not instrumented. In that case it proceeds on inspection, production and maintenance evidence and says that sensor data was unavailable. If the shop also lacked inspection measurements, the skill would run no statistical process control (SPC) drift check and would reason from the condition as described.